Back when a building-materials distributor's trend reports ran on Claude Fable 5.1, nudging the model one step up improved them. The developer copied that choice into a trial configuration for Claude Fable 5.2 and expects the same gain.

The setting is effort, chosen per request, which trades cost for intelligence, and its payoff differed by model in Anthropic's November 3, 2026 measurements. On the 44 fully graded tasks of DeepResearch Bench II, a research-agent benchmark, moving from `low` to `medium` gained Claude Fable 5.1 1.9 points (95% interval 0.6 to 3.1). Claude Fable 5.2, run before its release, gained only 0.6 (-0.6 to 1.8), an interval that includes zero. From `low` to `high`, Fable 5.1 gained 2.3 points (1.3 to 3.3) and Fable 5.2 gained 3.3 (1.7 to 4.9).

For the Fable 5.2 trial, the developer should test all three levels rather than inherit `medium`.